**Q: My MCP server is configured as `my.server`. What do I put in a Claude Code permission rule for it, dot and all?**

Leave the dot out. Claude Code's MCP rules take the form `mcp__<server>__*`, and `<server>` has to be spelled the way it appears in that server's tool names, which isn't always the way you configured it. Characters such as `.` or spaces become `_` in tool names.

So a server configured as `my.server` is matched by `mcp__my_server__*`. To allow all of its tools, put this in your settings:

```json
{
  "permissions": {
    "allow": ["mcp__my_server__*"]
  }
}
```

When you're unsure of the spelling, look at the name of one of the server's tools and copy the server part from it.